**I dropped a model from our Claude Desktop list by mistake, and scheduled tasks moved to something else. Do users now have to edit every task by hand?**

No, listing the model again fixes it. In Claude Desktop on third-party (3P) 20.10192.0 or later, a scheduled task whose model has left the configured list continues on a replacement: a model of the same family and the same or a newer version, or the default model if there is no such model or `alwaysStartWithDefaultModel` is `true`. That switch isn't permanent for scheduled tasks. Once you put the removed model back in `inferenceModels`, the list of models that the picker offers, the scheduled task returns to its own model.